**My team works mostly with Amazon's tools. Is there an Amazon product that can take traces of our Claude agents?**

Amazon CloudWatch Omni can. It is one of Anthropic's partner platforms for OpenTelemetry tracing, and it accepts Claude traces over the OpenTelemetry Protocol (OTLP). Its purpose is to let you build, observe, evaluate, and optimize your agents.

The Claude API and the Anthropic SDK can trace Messages API requests, tool uses, and Managed Agents sessions. Each trace records one request as a series of spans, where a span is a single step such as a model request or a tool use. If you want spans for Managed Agents turns in CloudWatch Omni, set up API tracing, because SDK tracing alone doesn't include those turns.